The authority hierarchy in the search-strategy skill of Anthropic's enterprise-search plugin orders kinds of material from most to least authoritative, and the order depends on the query type. For factual or policy questions, wiki and official docs rank first, followed by shared documents, email announcements and chat messages. For "what happened" or decision questions, the order is meeting notes, thread conclusions, email confirmations, then chat messages. For status questions, it is the task tracker, recent chat, status docs, then email updates.